**`Read`, `Edit`, and `Write` in `--allowedTools`**

`Read`, `Edit`, and `Write` are Claude Code's file tools. Listing them in `--allowedTools`, the flag that lets Claude use tools without a permission prompt, allows Claude to read, edit, and create files without asking during a `claude -p` run. The approval has exceptions, which include writes to protected paths and reads from network paths.

```bash
claude -p "Apply the lint fixes" --allowedTools "Read,Edit,Write"
```